A maintainer of an internal tools codebase has just finished a refactor and wants a record of it where her colleagues will look, which is the team's Notion workspace. She dislikes memorizing command names and wonders whether an ordinary request would work.

With the Notion plugin for Claude Code installed, it can. The plugin offers slash commands such as `/notion-search` and `/notion-create-page`, but users can also ask Claude directly. Direct requests can be to search their Notion, create documentation, set up task tracking, or document code changes in the team's knowledge base. Her refactor falls under the last of these, so she can ask Claude to document the code changes in the knowledge base. If follow-up work remains, she can make a second request asking Claude to set up task tracking.